**A restart deadline that never seems to arrive**

Two days after installing a new Claude Desktop version, Kofi sees field engineers whose app still hasn't restarted, although he set `installedUpdateEnforcementHours` to 24. His third-party (3P) deployment has `disableAutoUpdates` set and `installedUpdateEnforcementEnabled` set to `true`, which turns on the automatic restart when nobody clicks **Relaunch to update**.

The wait isn't measured in calendar time. The hours count only while the app is open and the computer is awake, so a sleeping laptop adds nothing, and they start again from zero each time the app starts. The restart also waits while Claude is working on a task. One exception applies: a task on an SSH host that the app expects to pick up again afterward doesn't hold the restart back. Kofi can lower the number, which accepts 1 to 72, to suit laptops that sleep often.